**Chicken-and-egg problem: my agent needs a skill's ID, but the skill hasn't been created yet. Two passes?**

One pass is enough. In files for `ant apply` (`ant` CLI 1.30.0 or later), resources refer to each other by path: wherever the Claude API expects another resource's ID, write the relative path to that resource's file. In `agents/reviewer.md`:

```markdown
---
name: Code reviewer
model: claude-opus-5-6
skills:
  - ../skills/pr-summary
---

You review pull requests for correctness, security, and readability.
```

Run `ant apply .` on the project, and the command creates the resources in dependency order and fills in the real IDs. For a resource that your files don't manage, write its ID (`agent_...`, `skill_...`) instead of a path.